**Questions and Answers: The Later Steps of TRES Onboarding**

These answers cover steps 3 to 8 of tres-onboarding, the skill in the TRES Finance plugin for Claude Code that onboards a new entity, customer or account into TRES Finance. Steps 1 and 2 upload the wallets and collect their on-chain data.

**What happens once the data has been collected?**
Three steps follow. Validate Balances (step 3) cross-checks TRES balances against on-chain sources. Reconciliation (step 4) reviews any balance gaps and resolves them. Cost Basis (step 5) configures and runs the cost basis calculation.

**How are outside addresses handled?**
The roadmap gives them two steps. Export Unidentified Addresses (step 6) extracts third-party addresses from transactions. Import Contacts (step 7) labels the identified addresses and imports them back into TRES.

**What is the last step?**
Rollup Rules (step 8) sets up transaction aggregation for high-volume wallets.

**Must every step be completed?**
No. The skill tells Claude to work through the steps in order, but the user can skip one that isn't relevant. An entity with no high-volume wallets, for instance, can leave out rollup rules.

**How does the user keep track of progress?**
After each step, Claude is instructed to give a brief summary of what was accomplished and to ask whether the user is ready to move on.

**Can these steps show dashboards or tables?**
Yes, when the dedicated skill for a step needs them; balance validation dashboards and recon (reconciliation) gap tables are the skill's own examples. The onboarding kick-off and the transitions between steps must remain text-only.